Something an agent writes down in one Claude Managed Agents session may be needed in a session next week. Text documents that the agent can read and write, held in a collection that persists across sessions, cover that need, and the collection is called a memory store. If that memory later needs reorganizing, a job can take the store plus past session transcripts as input and write a new, reorganized store. That job is the Dreams feature.